The abbreviation CMEK expands to customer-managed encryption keys. It names an arrangement with two parties. The customer creates a key in its own AWS KMS, Google Cloud KMS, or Azure Key Vault and keeps control of that key. Anthropic, for its part, uses the key to encrypt certain data at rest, meaning certain data that Claude stores.